# Will request snapshots change after the `MessageParam` split?

Some teams record the JSON their code sends to the Claude Messages API and compare it on every build. The SDK versions for API version `2026-10-21` turn `MessageParam`, the type for one message in a request, into a union with one type per role. That change is almost invisible in a snapshot.

**Java v3.** In v2, `MessageParam` was a single class carrying a `role` and a `content`. Version 3 makes it a union of `UserMessageParam`, `AssistantMessageParam` and `SystemMessageParam`, and promotes the nested `MessageParam.Content` to the top-level `MessageContentParam`. The beta classes mirror these names with a `Beta` prefix. The serialized output is the same, with one exception: a beta system message now lists `role` ahead of `content`.

**Go v2.** A struct literal no longer contains the role, yet the role is still sent, because each role's type marshals its own:

```go
anthropic.MessageParam{OfAssistant: &anthropic.AssistantMessageParam{
	Content: blocks,
}}
```

`OfUser` takes a `*UserMessageParam` and `OfSystem` a `*SystemMessageParam`. The JSON matches v1 except for key order in a beta system message.

**PHP.** A message written as an array works as it did and must keep its `'role'` key. The per-role classes are in `Anthropic\Messages`, with the beta ones in `Anthropic\Beta\Messages`.

**Fixtures built with helpers.** These need no source edit for the split. In Go they are `NewUserMessage`, `NewAssistantMessage`, `NewBetaUserMessage`, and `ToParam` on `Message` and `BetaMessage`. In Java they are `addUserMessage`, `addAssistantMessage` and `addSystemMessage` called with a `String`, `addMessage` called with a `Message` or `MessageParam`, and `Message.toParam()`.

If a Java or Go snapshot of a beta system message differs after the upgrade, check first whether only the order of its keys moved.